**Q: Claude for M365 has two sets of rules for error reports. Which applies to members we manage from the Enterprise Admin Console?**

Both apply, at different times. Until a member has connected to your provider, error reports sent to Sentry follow the rules for a Claude account sign-in. Those reports include the user's account ID, the type of error, the hosts the add-in contacted, and the browser's whole user agent string, among other details.

Once the member has connected, reports follow the rules for third-party platform deployments. After the add-in has loaded the sign-in, such a report holds only the error type, its place in the code, the add-in's version, the Office app with its platform and version, the sign-in type, and the name of the built-in tool that failed.